Claude Opus 4.8, named by the `default_opus_model` input, is the fallback model in a Fable scan when the Claude Security Plugin's GitHub Action runs on a cloud provider. The fallback also covers auto mode's classifier, which checks the scan's commands. Without that input, the classifier falls back to an Opus model. Behind a model gateway, the input takes the gateway's name for Claude Opus 4.8. The Google Cloud sample uses:

```yaml
          default_opus_model: claude-opus-4-8
```